**One call to Claude in my code, three requests in my proxy log. Is the Anthropic Python SDK supposed to do that?**

Yes, provided the earlier attempts failed in a retryable way. The `max_retries` option defaults to 2, which allows the original attempt plus two retries, three in all. The SDK retries these failures:

- connection errors
- timeouts
- 408 Request Timeout
- 409 Conflict
- 429 Too Many Requests
- 5xx server errors

An `x-should-retry` response header, when present, is followed instead of the status. If you want a single attempt per call, disable retries on the client:

```python
from anthropic import Anthropic

client = Anthropic(max_retries=0)  # default is 2
```

For a single request, `client.with_options(max_retries=...)` sets a different number.